# Design note: where the `AnthropicGoogleCloud` base URL comes from

The TypeScript client in `@anthropic-ai/google-cloud-sdk` needs a base URL for its requests to Claude Models on Google Cloud (Anthropic managed). The URL is either derived from three settings or supplied whole, and each setting can be given as a constructor option or an environment variable.

| Option | Environment variable |
| --- | --- |
| `project` | `ANTHROPIC_GOOGLE_CLOUD_PROJECT` |
| `location` | `ANTHROPIC_GOOGLE_CLOUD_LOCATION` |
| `workspaceId` | `ANTHROPIC_GOOGLE_CLOUD_WORKSPACE_ID` |
| `baseURL` | `ANTHROPIC_GOOGLE_CLOUD_BASE_URL` |

## Derived URL

The three inputs behave differently when they are missing.

- **Project.** This is the GCP project id. With no option, no variable and no `baseURL`, the client looks the project up lazily in the caller's Google credentials, at or before the first request.
- **Location.** The GCP location is optional, and `global` applies when none is given.
- **Workspace id.** A value such as `wrkspc_...` must be provided when the URL is derived. The exception is the group of organization-level routes, `/v1/organizations/*`, `/v1/compliance/*` and `/v1/user_profiles`, which work without one.

A service that calls `client.messages.create`, has Google credentials from which the project can be resolved and accepts the `global` location can thus be configured with the workspace id alone:

```ts
const client = new AnthropicGoogleCloud({ workspaceId: 'wrkspc_...' });
```

## Explicit URL

Setting `baseURL` replaces the derivation. The client then uses the given address in place of the one it would have assembled from `project`, `location` and `workspaceId`.